**Actions `/policy-redraft` leaves alone**

The `/policy-redraft` skill in the regulatory-legal plugin of Anthropic's claude-for-legal repository has firm limits. It does not apply the redraft to the original policy document, because that is the policy owner's action. It does not close the gap in the tracker, since gaps close when the redraft is applied and approved. It also does not rewrite the whole policy, and instead makes the smallest possible edit that closes the gap.